# Lab exercise: connect a ticket-routing agent with Python and the `ant` CLI

In this exercise, a Claude Managed Agents agent gains access to an MCP server at `https://mcp.example.com/mcp` through a workload authorization grant (WAG), so that it calls the server as itself. WAG is a by-request beta on the Claude API. The exercise assumes that your organization has access, the server supports WAG, and the agent declares the server.

**Step 1: vault.** Create one with the Python SDK and note its ID.

```python
vault = client.beta.vaults.create(display_name="Service accounts")
print(vault.id)
```

**Step 2: credential.** Put your vault's ID after `--vault-id`.

```bash
ant beta:vaults:credentials create \
  --vault-id vlt_011CZkZDLs7fYzm1hXNPeRjv \
  --display-name Tickets \
  --auth '{type: wag, mcp_server_url: "https://mcp.example.com/mcp", scope: "tickets:read"}'
```

Keep `auth` on the `--auth` flag. Some `ant` releases drop `scope` without warning when it is passed through standard input.

**Step 3: issuer.** Find `issuer` in the `auth` object of the response and copy the URL, which identifies your organization.

**Step 4: registration.** The place to register depends on the MCP server. Look through its documentation or admin settings for how it accepts workload authorization grants, enter the full issuer URL, and give your agent access. You might also need agent IDs or a workspace ID. For a multiagent session, include every agent that calls the server. An inline agent takes the identity of the session's agent. The ID of the workspace where sessions run covers all agents there, both current and future.

**Step 5: session.** Reference the vault at session creation, as you would any other vault.